**Why a slash or an accent can look different in a tool call**

A date such as `03/14` contains a forward slash, and a name such as `José` contains a Unicode character. When Claude passes values like these to a tool through the Claude API, the characters in the serialized JSON may be escaped one way by one model version and another way by a different version. This is the JSON escaping difference between model versions, and it covers both Unicode and forward-slash escaping. Parsing removes the variation, as this JavaScript shows; raw string matching should never be used.

```javascript
const a = '{"date":"03/14"}';
const b = '{"date":"03\\/14"}';

console.log(JSON.parse(a).date === JSON.parse(b).date); // true
```